Priya leads analytics at a furniture retailer whose data lives in Snowflake, while a sister company runs on BigQuery. She wants any skill that Claude generates for her team to carry query guidance for her own warehouse and not her colleagues'.

The data-context-extractor skill handles this. It belongs to the data plugin in Anthropic's knowledge-work-plugins GitHub repository, and it includes a SQL dialect reference at `references/sql-dialects.md`. That file tells Claude: "Include the appropriate section in generated skills based on the user's data warehouse." It covers five dialects: BigQuery, Snowflake, PostgreSQL/Redshift, Databricks/Spark SQL and MySQL. Each has its own ready-made Markdown block on matters such as table references, safe division and date functions, which are written differently in each dialect. Priya's generated skill would get the Snowflake block, and the sister company's would get the BigQuery one.